**Unexpected traffic under EFS from a second model**

A patent drafting tool uses Claude Fable 5.2 for long analyses and a different Claude model, one with no data retention requirement, for tagging documents. Both run in one Claude Platform workspace. The team arranged for encrypted request data to go to its own cloud bucket because of the first model, and assumed the tagging calls would be left out.

They won't be. The arrangement is Enterprise Frontier Safeguards (EFS), in beta, which gives eligible organizations Zero Data Retention on Claude's most capable models. After EFS takes effect for a Claude Platform workspace, it applies to requests to all models in that workspace, including models that don't require data retention. The tagging requests therefore fall under EFS too. Moving them to a workspace without EFS is the way to keep them out.